# Self-test: four sign-in scenarios for a Claude Enterprise MCP tunnel

In each scenario an MCP server is to be served through a Claude Enterprise MCP tunnel. A route maps a name to an internal server, a custom connector makes the server available in claude.ai, and the authorization server handles OAuth sign-in.

**1. A team asks for a route to an MCP server that has no OAuth.**
Decline. Routes should lead only to MCP servers that require OAuth and, where sign-in needs it, to their authorization server.

**2. The authorization server runs inside your network and has no route.**
It needs one, as it also would if its source-IP allowlist blocked Anthropic. Follow the procedure for setting up OAuth sign-in in place of the standard connector steps.

**3. The authorization server's allowlist blocks Anthropic. It has a route, but split metadata hasn't been published.**
The standard steps don't apply here either. Set the Tunnel OAuth configuration in their place.

**4. The internal authorization server has both a route and split metadata.**
Open the MCP server's `/.well-known/oauth-protected-resource` document and read `authorization_servers`. It must list the hostname of the authorization server's route, or sign-in can fail. When the hostname is missing, edit the document as step 4 of the procedure for publishing split metadata shows. When it's present, continue with the standard steps:

1. Give an Owner or Primary Owner the connector URL, the authentication settings, and any OAuth client ID.
2. The Owner opens **Organization settings > Connectors**, clicks **Add** or **Add connector**, and selects the custom option, with type **Web** if asked.
3. The Owner enters the URL, name, and authentication settings, keeps **Tunnel OAuth configuration** off, and clicks **Add**.
4. A test tool call confirms the route.